**Rows 7, 8, 9, and 15: `null` attestation after `attested`, `changed`, or `renewed`**

Compliance API Security posture daily check, by stored value:

- Row 7, `completed`: Expected if `status` is neither `not_attested` nor `failed` with `null` `current_value`, and row 6 does not fit.
- Row 8, `control_failed`: Expected with `failed`, an automatic-check status, or `not_attested` from `review_date` (UTC) on. Act once when `status` leaves `failed` from that date.
- Row 9, `accepted_risk`: Expected with `passed`, `matches_profile`, or `exceeds_baseline`. Store a placeholder.
- Row 15, no earlier row fits: Look into; most likely cleared. Store a placeholder and flag once.